**Q: Could MCP members agree among themselves to use only MCP, or pressure a company to stop selling something that doesn't follow the spec?**

Neither is permitted. The Model Context Protocol (MCP) project may establish standards, technical requirements and specifications, which its Antitrust Policy collectively calls "requirements". The policy then places two limits on participants. They shall not enter into agreements that prohibit or restrict any participant from establishing or adopting other requirements, which rules out an exclusivity pact like the one you describe. They also shall not undertake any effort, directly or indirectly, to prevent any firm from manufacturing, selling or supplying a product that does not conform to a requirement. That second protection extends to any firm, whether or not it participates in the MCP project.